Which merged branches can go? How does each branch compare with main? Where do the tags and HEAD (the marker for what is currently checked out) sit among the branches? A plugin in the Claude marketplace answers these questions about a Git repository by drawing a branch graph with tags and HEAD, reporting each branch's standing against main, and pointing out merged branches that can be removed. The plugin is Branchline.